One of a florist's biggest accounts posted a harsh review and has not ordered in months. The florist is deciding whether to write or pick up the phone. Anthropic's small-business plugin covers a similar case in the example report for its review-reputation skill. At the sample business Okonkwo Mechanical, Dana R. is a quiet customer with USD 9,140 in lifetime spend, a 7-month gap where 3 months is normal, and a one-star review dated Jul 12. The example's suggestion to the owner, Ray, is: "For Dana I'd suggest the call rather than an email. She spent USD 9,000 with you and just left a one-star — an email reads as a mailing list." The choice stays with Ray, who picks the call for Dana.